What a cache probe prints is the full set of four usage meters, once per request. The probe is a scratch script that checks Claude API prompt caching by sending the same request twice at the cost of real tokens. Two of the meters concern the cache, and two are the regular ones. In plain Python, where `first_usage` and `second_usage` are dictionaries holding each response's usage meters:

```python
meters = ["input_tokens", "cache_creation_input_tokens",
          "cache_read_input_tokens", "output_tokens"]
for usage in (first_usage, second_usage):
    for name in meters:
        print(name, usage[name])
```